**Q: I manage our Claude Desktop 3P fleet and want a human to confirm certain GitHub and Microsoft 365 writes every time, even in Auto mode. How, and does timing matter?**

Set each of those tools to `"ask"` in the `toolPolicy` of the built-in server's `managedMcpServers` entry. With `"ask"`, Claude Desktop on third-party (3P) deployments asks the user before every call to that tool, Auto mode included.

Timing does matter: deploy the setting before devices update. Versions before 19.39161.0 ask before each call in Auto mode, but in Claude Desktop 19.39161.1 or later, a safety classifier decides on built-in write tool calls in an Auto mode task and the user sees no prompt.